**Placement of `tool_result` blocks in Claude API message history**

`tool_result` blocks, which answer Claude's `tool_use` requests, must come immediately after those requests in the message history. No message may sit between the assistant message that calls the tools and the user message that holds the results. Async tools, whose calls are answered before the tool finishes, adjust the rule: it covers the first `tool_result` block for a call, while subsequent blocks for the same call belong in later messages.